Before writing any code, a developer at a museum wants a plan. The collection has photographs, curator notes and audio guides, and he is unsure what should be stored, what should be derived and what needs an index. The Pixeltable plugin in the Claude marketplace has an agent for this stage, called the Pipeline Architect. It designs Pixeltable schemas, meaning the structure of the data, for multimodal machine learning (ML) pipelines. Its design work maps out five kinds of elements: tables, views, computed columns, indexes and UDFs (user-defined functions). The developer gets this help by describing the goal in ordinary words. One example request given for the Pixeltable plugin's built-in agents is "design a RAG pipeline for PDF documents", where RAG means retrieval-augmented generation.